In Anthropic's claude-for-legal GitHub repository, the ai-governance-legal plugin's policy-starter skill has Claude draft only the AI usage policy sections the user picked from a scope checklist, keeping the checklist's order. Each drafted section has four parts: a header and scope sentence, substantive rules adapted from the cited model policies, inline attribution where a rule is adapted from a specific source, and open questions at the bottom. An attributed rule carries a tag such as `[ABA Formal Op. 512]`.